**I've mapped the 400s and 409s for updating a Workspace through the Claude API. Am I done, or do other statuses have their own codes?**

Two more statuses need entries. The beta Update Workspace endpoint (POST `/v1/organizations/workspaces/{workspace_id}`) has a single error code under HTTP 403, which is `sandbox_egress_restricted`. Under HTTP 503 it has two codes: `authorization_check_unavailable` and `change_outcome_unknown`.

All three are values of `error.details.error_code` in the response body, the same field that holds the 400 and 409 codes. A 503 from this endpoint can therefore carry either of two endpoint-specific codes, so read the field to tell them apart. Beyond these, the endpoint can also return the Claude API's general HTTP errors.